Before building a listener-analytics feature for a podcast network, an engineer sketches a plan: Claude writes a script that spreads work across eight cores, pulls download logs from the network's server, and loads an 8 GB export into memory.

The Claude API's code execution tool (`code_execution_20260120`) can run the analysis on Anthropic's infrastructure, but the plan has to match its sandbox, an isolated container with these limits:

| Resource | Limit |
| --- | --- |
| CPU | 1 |
| RAM | 5 GiB |
| Disk | 5 GiB |
| Internet access | None |
| Python version | 3.11 |

Each part of the sketch needs a change. A single CPU rules out the eight-core design. The script cannot reach the log server, so the logs must be uploaded in a supported format such as CSV. An 8 GB export exceeds both memory and disk, so the app should split or reduce it first.